**Confirming that an environment key was revoked**

After an environment key (the Claude Console's term for an environment access token) is revoked, the event can be found in the Claude Compliance API feed by calling `GET /v1/compliance/activities`. Match on `token_id` to confirm which token was revoked, and read `environment_id` to see the environment it had granted access to. The record's type value is `environment_token_revoked`.